**How can my Java code tell a rate limit from an overload when a Claude API call fails? I'd rather not parse message strings.**

Catch `AnthropicServiceException`, from the Claude Java SDK's `com.anthropic.errors` package, and call `.errorType()` on it. The method exists for programmatic error classification and returns `Optional<ErrorType>`, with values such as `RATE_LIMIT_ERROR` and `OVERLOADED_ERROR`.

```java
try {
    client.messages().create(params);
} catch (AnthropicServiceException e) {
    e.errorType().ifPresent(type ->
        System.out.println("Error type: " + type)  // RATE_LIMIT_ERROR, OVERLOADED_ERROR, etc.
    );
}
```

Because the return value is an Optional, unwrap it with `.ifPresent(...)` before acting on it. Those two values are examples, and other error types exist, so account for them when you branch on the type.